**What does `platform_agent_deployment_run_triggered` mean?**

It means an agent deployment was run on demand on the API platform. The type appears in the Claude API's compliance activity feed, returned by `GET /v1/compliance/activities`, where its response object is called `PlatformAgentDeploymentRunTriggered`. The required `deployment_id` string, shaped like "depl_01HX...", tells you which deployment was run, and the activity also has a required `actor` field. Creating or editing a deployment is logged under other types, `platform_agent_deployment_created` and `platform_agent_deployment_updated`, so `platform_agent_deployment_run_triggered` is the one to look for when you want on-demand runs.